**Claude Code says it "couldn't verify" my org's policy. Does that mean my admin banned cloud sessions?**

That message isn't a policy denial. It means Claude Code couldn't load your organization's policy for cloud sessions. While the policy request hasn't finished, you get:

```text
Couldn't verify your organization's policy for cloud sessions. Check your network connection and try again.
```

Check your network connection and try again. If you're inside a Claude Code session, restart Claude Code first and then retry.

An actual denial reads differently. When the organization's `allow_remote_sessions` policy is off, the message begins `Cloud sessions are disabled by your organization's policy.` Before v2.1.296, the `Couldn't verify` message also appeared when the policy request had failed outright.